Section 6.1.2 of the FDA Clinical Protocol Template in the anthropics/healthcare clinical-trial-protocol skill covers dose escalation. If applicable, the protocol describes the escalation scheme and dose regimen using exact doses rather than percentages. It states any minimum period required before a participant's dose might be raised to the next higher dose or dose range, and provides the criteria used to determine escalations. For a participant who is responding positively, it should specify whether administration would progress to still higher doses.